Enterprise focus, leadership, and product taste were the three reasons Yusuke Kaji gave for Rakuten's choice of Anthropic as a partner. Kaji is General Manager of AI for Business at Rakuten. An Anthropic article from July 2026 dated the company's use of Claude to March 2025 and reported that it covered AI features for millions of customers, agents across business functions, and faster software development with Claude Code.